Does this system prompt, combined with these tools, make the agent behave as intended? For a Claude Managed Agents agent (the feature is in beta), the fastest answer comes from running it right where it was configured. Once configuration is done, a test session can be started directly in the Claude Console, through the component known as the inline session runner.